A solo game developer wants to sell expansion packs from her website using Stripe. She has found several conflicting ways to build the payment step and wants to know which one Stripe itself recommends.

With the Stripe plugin for Claude, the method is to ask. The plugin's listing in the marketplace on claude.com tells users to ask Claude about Stripe best practices when implementing payment flows, and says it will guide them using Stripe's recommended CheckoutSessions API and modern payment methods. A plain question is enough:

```
What are Stripe's best practices for implementing my payment flow?
```

The listing describes CheckoutSessions as one of the modern Stripe APIs, alongside PaymentIntents and the Billing APIs. It also says the plugin helps developers avoid deprecated APIs and warns against legacy patterns like the Charges API.